**`compaction_control` in the Python SDK v1.0 and later**

`compaction_control` configures client-side compaction, the beta feature where an SDK tool runner replaces conversation history with a summary. In v1.0 and later of the Claude API Python SDK, the tool runner does not support it. Python developers on those versions use server-side compaction at a token threshold, which Anthropic's servers handle. It works together with the tool runner: the request passes the `compact_20260112` edit in its `context_management` parameter.